Knowing which tools to call on the company's MCP servers without being told, following instructions precisely and producing content that could actually be used were the strengths one executive saw in Claude. Rival models, he said, had trouble orchestrating complicated tool calls or left output needing significant human rework. This is the assessment of Presien CEO Mark Richards, quoted in an Anthropic case study that names no particular Claude model.